**Local checks for claude-cookbooks before I push?**

The contributing guide for the anthropics/claude-cookbooks repository gives a validation suite of two commands for local testing:

```bash
# Check all notebooks
uv run python scripts/validate_notebooks.py

# Run pre-commit on all files
uv run pre-commit run --all-files
```

The first runs the repository's `scripts/validate_notebooks.py` script, which checks all notebooks. The second runs pre-commit across every file. In this repository the pre-commit hooks, which also run automatically before each commit once installed, format code with ruff and validate notebook structure. Both commands go through `uv`, the package manager that the Claude Cookbooks guide recommends.